A logistics company's platform team has given a developer a service account API key for a PHP job that summarizes shipment notes with Claude. The key is scoped to the whole organization, and the developer needs to say which workspace the job's requests belong to.

For the Anthropic PHP SDK, the rule is that a personal or service account key scoped to the organization goes together with a workspace ID, set in the `anthropic-workspace-id` request header. His key meets that condition, so the job's requests have to carry the header with the ID of the intended workspace. The SDK has a per-request option for selecting a workspace, described under "Select a workspace" on the Developer API keys page.

API keys are not the only route. Workload Identity Federation is also among the authentication options available to SDK users, should his team want to compare approaches.